The lead-finder skill in Anthropic's Small Business plugin ranks customers by value rather than by revenue alone when it derives an Ideal Customer Profile, a description of a business's best customers. Its guide defines a customer worth having as one that pays well, pays on time and stays, and it ranks on all three with this formula:

```
value = total revenue x tenure in years, discounted for slow payment
```